**iPhone Duo in the iOS Simulator pane**

The iOS Simulator pane in Claude Desktop's Code gained iPhone Duo support in v6.6395.0 (2026-11-17). With it, a developer can test an app on an iPhone Duo simulator and fold the device closed, half open, or open. The feature requires Xcode 27.1 or later. At release, it was not yet available in third-party deployments.